On Friday afternoon Victor, an organization Admin at a managed services provider, noticed that one client-facing workspace in the Claude Console was listed as inactive for the access Anthropic had approved. He considered applying all over again.

The fix lies inside the workspace. A program is the access Anthropic issues to an approved organization, and it applies only to API traffic from workspaces that meet its requirements. When a workspace shows as inactive for a program, Victor opens that workspace, selects "Manage," then "Programs," and checks the Qualifications panel for an unmet requirement. He fixes each unmet requirement, since there may be more than one, and tries again. For the Cyber Verification Program, a requirement to check is data retention, which is turned on under Manage, then Privacy controls.